**Safety Case and Transcript storage** is one of two Claude Console storage settings for a workspace that uses Enterprise Frontier Safeguards (EFS), in beta on Claude Models on Google Cloud (Anthropic managed). Select the same bucket there as under the other setting, **Sealed Safety Data storage**. With no bucket under **Safety Case and Transcript storage**, the save fails. After a bucket is saved there, you can't clear the setting while the workspace is on EFS. If the setting doesn't appear, contact your Anthropic account team before saving.